Noor designs ads for a skincare brand and has been asked for a fresh batch of images. The spreadsheet she was handed lists ad names and results, but it tells her nothing about what the strong ads look like or which ones audiences have tired of.

For this, the Whatagraph Marketing plugin for Claude offers `creative-review`. It reviews ad creatives, the visual material of the ads, on Meta, Google, TikTok, LinkedIn and other channels. Its method is to look at the actual images next to their results, which supplies the link that Noor's rows of names lack. The review covers winners, losers, what the best ones share, and fatigue. She can use the shared traits of the best ads as a brief, and the fatigue findings to decide what to replace.